A market-research firm runs agents over client survey data in sandboxes that it hosts itself. Each sandbox has to talk to the Claude API, but the team has learned that code inside could bring its own Developer API key and use features that contact other servers, such as the MCP connector. A host allowlist doesn't help, since it controls where traffic goes and not what it carries.

For self-hosted Claude Managed Agents (beta), the fix has two parts. Place a proxy outside each sandbox, and have it forward only the API calls that belong to that sandbox's session. Then block all other routes to the API, so the proxy can't be bypassed.

An example is the NVIDIA OpenShell sandbox in the `anthropics/claude-quickstarts` GitHub repository, under `managed-agents/self-hosted-sandboxes/openshell`. It uses a spawn script, a script that the `ant` CLI calls to launch a sandbox for each session.